The quickest way for an estimator to sanity-check a new price is to recall a similar job and what it went for. A search for such jobs tries the identical part number first. After that it widens to parts that are alike in material, process and size. The quote-build skill of the Claude for Manufacturing plugin calls these earlier jobs comparables and gives Claude that search order.